**Q: My export quit partway through and there's no zip file anywhere. Do I have to reinstall the app?**

Reinstalling isn't part of the fix. When an export from Claude Desktop on third-party (3P) stops before it finishes and no file is saved, click **Try again**.

If the export stops a second time, ask your administrator to copy your data. That's the other way to move to a new device: on devices that get their configuration from MDM or from the Enterprise Admin Console, the administrator copies your application-data directory and related folders to the same paths on the new device. Your data stays on the old device, so keep that device until the move is finished.